**Where to find an MCP server's webhook-signing key**

A gateway looking for the ed25519 key behind a `v1a,` webhook signature will not find it at the OAuth `jwks_uri` from RFC 8414, because that set belongs to the authorization server and signs tokens. SEP-3415 (MCP Events extension, created 2026-10-05) puts the MCP server's own keys on its Server Card as a JWK set with `kty: "OKP"` and `crv: "Ed25519"`. Every key has a `kid`, and old and new keys appear together during rotation. This placement relies on ext-server-card#55 introducing `extensionsInfo`. The member to read is `signingKeys`, inside:

```
remotes[].extensionsInfo["io.modelcontextprotocol/events"].webhooks
```